An editor who keeps pasting the same house style rules into claude.ai chats can package them once instead. On a Pro, Max, Ultra, Team or Enterprise plan, with code execution turned on, she compresses the folder holding her `SKILL.md` instructions into a zip file and uploads it. The result is a custom Agent Skill; outside those plans, or without code execution enabled, the option is not available.